**Q: Where should a Claude Code mod call `$.agent.register` so reloads don't break it? I figured `session.start` was wrong because it only fires once.**

`session.start` is the right place. It runs again in each fresh copy of the mod's hooks module after a reload, so a `$.agent.register` call made there comes from the copy that stays loaded.

The risk lies with code still running in the old copy after the mod is reloaded or unloaded, such as a hook that hasn't returned yet. A call from there is rejected with `$.agent.register refused: the hooks module that made the call is no longer loaded (it was reloaded or removed)`, and the agent isn't registered. If the hook doesn't catch that rejection, it fails and Claude Code skips it.